Not requesting thinking does not make it safe to rewrite history in Claude's beta tool runner. Consider a developer who shortens a message from three turns back and then lets the loop continue. The next request may come back with a 400 error, and changing the tools or the system prompt can have the same effect. The cause, on models that have it, is preserved thinking: the edit invalidates the thinking blocks that come after the changed content.